A developer at a furniture retailer already runs a product search service. By the time a shopper's question reaches the backend, the matching care guides have been found. She wants Claude to answer from those guides and show which one each claim came from, and she assumes she must wrap her search in a tool that Claude calls.

A tool is only one of two routes. In the Claude Messages API, a `search_result` content block, which holds a `source`, a `title` and an array of text blocks, can also go straight into a user message as top-level content. Claude can cite it from there when citations are enabled:

```json
{
  "type": "search_result",
  "source": "kb://article-1234",
  "title": "Oak Table Care",
  "content": [{"type": "text", "text": "Wipe spills with a dry cloth."}],
  "citations": {"enabled": true}
}
```

This placement applies to the Messages API. Managed Agents accepts these blocks only in tool results.